**Our last-touch report makes display and PR look useless. Should I move all that budget into search?**

Not on that evidence alone. The performance-report skill in Anthropic's Marketing plugin (GitHub repository anthropics/knowledge-work-plugins) warns against optimizing one channel in isolation based on single-touch attribution, meaning a model that gives all the credit for a conversion to one interaction. Last-touch models credit the final interaction, so awareness channels such as display, social and PR will always look bad in them. The bias runs the other way too: first-touch models credit the first interaction, so conversion channels such as search and retargeting will always look bad there. Your display and PR numbers may reflect the model more than the channels.